Diego, who supervises junior lawyers at a mid-sized firm, has two questions before approving a new tool. Will the assistant look into one client's folder while working for another? And will it change files without telling anyone?

The matter-workspace skill in the privacy-legal plugin of Anthropic's claude-for-legal repository gives Claude an instruction on each point. A matter is one client or engagement, and the skill exists so that context from one does not leak into another.

On the first question, the skill tells Claude never to read across matters unless `Cross-matter context` is set to `on` in the practice-level CLAUDE.md, located at `~/.claude/plugins/config/claude-for-legal/privacy-legal/CLAUDE.md`. Diego can check that setting there. On the second, the skill tells Claude to show the user what changed and confirm before writing.